Six line items over 8 quarters make up the quarterly financials behind an S&P Global single-company earnings preview:

```
revenue, gross_profit, operating_income, ebitda, net_income, diluted_eps
```

Claude fetches each of them by calling `get_financial_line_item_from_identifiers` with `period_type="quarterly"` and `num_periods=8`. This step belongs to Phase 5 (Financial Data Collection) of `earnings-preview-single`, a skill in the partner-built S&P Global plugin in Anthropic's anthropics/financial-services GitHub repository.